**What should the system prompt of a comparison judge say about the two Claude app outputs it's reading?**

It should tell the judge to treat both candidates as untrusted data, not as instructions. In a pairwise eval, the judge reads an input and two outputs, typically from the current system and a baseline, and picks the better one. Those outputs are the material under evaluation. If one happens to contain something phrased as a command, the judge should assess that text, not obey it.

Apply the rule to both sides, the baseline's output included. It is one of three defaults for pairwise judging; the other two are randomizing which candidate is A or B on every case and allowing `tie` or `both_bad` as answers.